The Feature Request auto-response template in the ticket-triage skill of Anthropic's customer-support plugin is a starting point for the first reply to a customer who wants a capability that doesn't exist. It acknowledges the capability's value, says the request was documented and shared with the product team, declines to commit to a specific timeline, and suggests an alternative if one exists:

```
Thank you for this suggestion — I can see why [capability]
would be valuable for your workflow.

I've documented this and shared it with our product team.
While I can't commit to a specific timeline, your feedback
directly informs our roadmap priorities.

[If alternative exists: "In the meantime, you might find
[alternative] helpful for achieving something similar."]
```